A veterinary clinic's intake bot must log every pet's symptoms through a `save_visit_notes` tool, so its developer forced that tool on each request. Later she turned on step-by-step reasoning for tricky cases on Claude Sonnet 4.6 (`claude-sonnet-4-6`), and the Claude API started answering with a 400 `invalid_request_error`:

```text
Thinking may not be enabled when tool_choice forces tool use.
```

The reasoning feature she enabled is extended thinking, a deprecated setting for earlier models that gives Claude a fixed thinking budget through `budget_tokens`. It can't be combined with forced tool use. The `tool_choice` parameter controls whether and how Claude calls tools, and the values `any` or a named tool both count as forcing. While extended thinking is on, `tool_choice` has to be `auto` or `none`. Switching her setting to `auto` clears the error.